Five hundred dollars a month is the ceiling on a pooled Claude Platform API credit built from seat counts, at $100 for every Premium seat and $20 for every Standard seat. Three Premium seats plus four Standard seats would produce $380, while six Premium seats would reach the cap and yield $500 rather than $600. This is how the monthly credit works on the Claude Team plan, as Anthropic announced it in October 2026.